**Is waiting built in, or do I define my own tool for it?**

*My plan was to write a custom `sleep` tool so Claude can pause during a long build. Is there something official?*

There is. Async tools on the Claude Messages API, which let you answer a slow call at once and send the outcome later, require the wait tool. Add this entry to the `tools` array next to your custom tools:

```json
{ "type": "wait_20261101", "name": "wait" }
```

On a supported model such as `claude-opus-5-6`, Claude calls it when it has nothing else to do or say until a result arrives, and your application answers that call. Async tools need no beta header of their own. Claude Opus 4.8 and newer models support them, and an older model returns a 400 error for a request with the wait tool.